A developer working with Claude on the claude-for-msft-365-install plugin wants to check how a filename pattern in one of its Mac scripts matches, and plans to try a few lines directly as a one-off command.

The plugin's `verify` skill warns against testing that way. The Bash tool runs zsh, while the plugin's scripts begin with `#!/usr/bin/env bash` and so run under bash. A line tried inline is therefore executed by a different shell from the one that runs the real script.

Bash-only behaviour, such as `shopt` and glob semantics (how wildcard patterns match filenames), should be tested inside a heredoc, a block of text fed to bash as its input:

```bash
bash <<'EOF'
…
EOF
```

The lines under test go between the two `EOF` markers, in place of the ellipsis.